A hostname under a public domain gets checked against Anthropic's site safety list when it opens in Claude Desktop's built-in browser, even when nothing but the organization's VPN resolves it. Names with an internal suffix, single-label names, private addresses and names that resolve to private addresses are never sent. Outside an Admin Console organization the lookup is signed out, without account, organization or device identifier. Inside one it is signed in and goes to the host serving the configuration. This is the site safety check of the browser that `builtinBrowserEnabled` allows on third-party (3P) deployments.